Not eligible for HIPAA, and not eligible for zero data retention (ZDR) unless the deployment is self-hosted Managed Agents under Legacy ZDR: this is the data handling status given for dreams, the research preview memory-curation feature of Claude Managed Agents. A developer checking which API paths the status covers will find three, for environments, agents and sessions. Their paths are `/v1/environments`, `/v1/agents` and `/v1/sessions`.